**Saving a Grafana dashboard and the 412 response**

HTTP `412` is what Grafana sends back when a dashboard save hits a version conflict. Changing an existing dashboard requires placing its `uid` and current `version` within the `dashboard` field of the body, next to `folderUid`, the boolean `overwrite` and `message`. The call returns these fields:

```
{"id","uid","url","status","version"}
```

Creation and updates share one endpoint, `POST /api/dashboards/db`, which is described in the grafana-api skill reference from Anthropic's claude-tag-plugins repository.